Shipping a site or an app, adjusting a domain's DNS, running WordPress and operating a VPS server can all be done from inside Claude Code when the services are on Hostinger. The plugin that makes this possible is Hostinger Connector, listed in the Claude marketplace. Its purpose is to put deployment, management and monitoring of Hostinger services in the same coding environment where the developer already works.